A solo founder wants her agent to file tickets in her issue tracker, which means giving it a key, and she needs somewhere to put that key.

Claude Managed Agents stores such credentials in a vault. She creates the vault with a `display_name`, then adds a credential to it. Here `BASE` is `https://api.anthropic.com/v1`, `H` holds the standard request headers, and `cred.json` contains the credential body.

```bash
VAULT_ID=$(curl -sS "$BASE/vaults" "${H[@]}" -d '{"display_name":"<founder name>"}' | jq -r .id)
curl -sS "$BASE/vaults/$VAULT_ID/credentials" "${H[@]}" -d @cred.json
```

To put the vault to use, she passes its ID in `vault_ids` when creating a session or a deployment. Secrets in a vault are write-only, so she cannot read the key back out later. Anthropic's launch-your-agent skill treats the vault step as optional, to be done only when a credential is in hand.